**Q: Which report builder should I expect to end up with on a normal install of the Claude API skill?**

Most likely the lite one. `build-report-lite.mjs` is always extracted with the Claude API skill, so it is present in `shared/evals/report/` under the skill's base directory. The full viewer, `build-report.mjs`, is not extracted with the skill, and neither is the `lib/` directory that belongs to it. A missing full builder is therefore the usual state, not a sign of a broken setup.

Plan your eval review around the lite output, a single static `report.html` with links to the trace files. Use the full builder only when `build-report.mjs` sits beside the lite one in the extracted skill directory. Don't look for a copy in your project to fill the gap.